`x-api-key` is an optional header on direct HTTP requests to the Claude API, kept as a legacy fallback for `Authorization`. Its value can only be a Developer API key, and access tokens do not go in it. The bearer header is broader, because its token may be a credential of either kind:

```
x-api-key: <Developer API key>
Authorization: Bearer <access token or Developer API key>
```

The two lines above show what each header accepts.